New hires at Aiko's game studio open the model list in Claude Code and see generic text beginning "Custom Opus model". Aiko maintains a separate wiki page explaining when to pick each entry, and nobody reads it.

The explanation can live in the `/model` picker itself. For a pinned model, meaning one whose ID is fixed with a variable such as `ANTHROPIC_DEFAULT_OPUS_MODEL`, Claude Code reads the display description from `ANTHROPIC_DEFAULT_OPUS_MODEL_DESCRIPTION`, `ANTHROPIC_DEFAULT_SONNET_MODEL_DESCRIPTION` or `ANTHROPIC_DEFAULT_HAIKU_MODEL_DESCRIPTION`. When one is unset, its row falls back to a default that begins `Custom Opus model`, `Custom Sonnet model` or `Custom Haiku model`. Aiko writes her guidance under `env` in `settings.json`:

```json
{
  "env": {
    "ANTHROPIC_DEFAULT_OPUS_MODEL": "<opus-model-id>",
    "ANTHROPIC_DEFAULT_OPUS_MODEL_DESCRIPTION": "Use for engine work",
    "ANTHROPIC_DEFAULT_SONNET_MODEL": "<sonnet-model-id>",
    "ANTHROPIC_DEFAULT_SONNET_MODEL_DESCRIPTION": "Use for gameplay scripts"
  }
}
```